A freelance developer is building a chat interface on Claude Code's SDK, which version 2.0.0 renamed the Claude Agent SDK. She wants replies to appear piece by piece, and she needs to tell messages apart without showing any twice.

Four Claude Code releases added what she needs. Version 1.0.109 added partial message streaming through the `--include-partial-messages` CLI flag. Earlier, 1.0.86 added UUID support for all SDK messages, along with `--replay-user-messages`, which replays user messages back to stdout. For the duplication worry, 2.0.5 added `SDKUserMessageReplay.isReplay` to prevent duplicate messages.

Her client also wants the app's own functions to be available as tools. Version 1.0.94 covered that by adding custom tools as callbacks to the SDK.